# Code Review: A Shell Helper for Looking Up a Role

A teammate submitted this helper for the Claude API's Get Compliance Role endpoint:

```bash
curl https://api.anthropic.com/v1/compliance/organizations/$ROLE_ID/roles/$ORG_UUID \
    -H 'Authorization: Bearer $ANTHROPIC_COMPLIANCE_API_KEY'
```

**Comment 1: the path parameters are swapped.** The route is `/v1/compliance/organizations/{org_uuid}/roles/{role_id}`. The organization UUID follows `organizations/`, and the role ID follows `roles/`. Both parameters are strings, so the types will not reveal the mistake, but the formats will. A `role_id` is a tagged ID, meaning a prefixed identifier like `rbac_role_abc123`, while `org_uuid` is a UUID. Printing the final URL makes the swap visible.

**Comment 2: the version header is missing.** The endpoint lists two headers, `anthropic-version` and `x-api-key`, both strings. Only `x-api-key` is marked optional, so add `anthropic-version`.

**Comment 3: the authentication style is right, but the quoting is wrong.** Sending the compliance API key as a bearer token in the `Authorization` header matches Anthropic's example for this endpoint, which does the same and omits `x-api-key`. Single quotes stop the shell from expanding `$ANTHROPIC_COMPLIANCE_API_KEY`, though, so the literal variable name would be sent in place of the key. Switch to double quotes.

**Suggested revision:**

```bash
curl https://api.anthropic.com/v1/compliance/organizations/$ORG_UUID/roles/$ROLE_ID \
    -H 'anthropic-version: 2026-10-21' \
    -H "Authorization: Bearer $ANTHROPIC_COMPLIANCE_API_KEY"
```

With these three changes, the helper names the organization first and the role second, sends version `2026-10-21`, and passes the real key.